A single check in the Claude TypeScript SDK recognizes an error response, an error event in a stream, a client timeout, and a connection failure that came before any response. That check is for `APIError`, reached as a property of `Anthropic`. A stream that drops partway falls outside it. The error's `status` picks out codes without a dedicated class, 402 being one, and `InternalServerError` narrows the match to 5xx responses like 500, 504, and 529.

```typescript
function statusOf(err: unknown) {
  if (err instanceof Anthropic.APIError) return err.status;
}
```